The real tool server for a recipe-planning product is weeks from ready, yet its developer wants to prove today that Claude can reach something on her private network. The quickstart for MCP tunnels (Claude Platform, research preview) includes a sample Python MCP server for that purpose. It runs from a stock image with no custom build:

```yaml
  hello-mcp:
    image: python:3.13-slim
    working_dir: /app
    volumes:
      - ./hello_server.py:/app/hello_server.py:ro
    command: sh -c "pip install --quiet mcp && python hello_server.py"
    restart: unless-stopped
```

The script is mounted read-only into `/app`, and the command installs the `mcp` package before running it. The script, `hello_server.py`, is short:

```python
from mcp.server import MCPServer

mcp = MCPServer("hello-server")


@mcp.tool()
def hello(name: str = "world") -> str:
    """Say hello to someone."""
    return f"Hello, {name}!"


if __name__ == "__main__":
    mcp.run(transport="streamable-http", host="0.0.0.0", port=9000, stateless_http=True)
```